**Q: If the same value appears both inside an MCP message and in the transport's wrapper around it, which one wins?**

The message body. Revision 2026-07-28 of the Model Context Protocol (MCP) says a transport binding MAY copy selected body fields into envelope metadata, meaning the data the transport carries outside the message itself, such as HTTP headers. That mirroring is optional and additional, and the body remains the source of truth. For the case where the two copies disagree, the rules come from the binding: any binding that mirrors metadata defines how mismatches are rejected. Streamable HTTP is a standard binding that does this mirroring.